Ask a member of your organization for help when you want a request to look up in a Claude Enterprise MCP tunnel's proxy log. Provided the MCP server already has a connector, the member opens their connector settings in claude.ai, locates it, signs in with **Connect**, and has Claude use one of its tools. This sequence is the tunnel's tool-call test, after which you search the `mcp-proxy` log within 2 minutes. If yours is a research preview tunnel, the test applies on release 3.0.0 and up.